**Why Claude Code on Vertex may run at standard speed**

When Vertex turns down fast mode, Claude Code drops back to standard speed. This fallback shipped on November 10, 2026, in Claude Code 2.1.322, the version that first brought fast mode to Vertex. A team running Claude Code through Vertex should check its region, because the addition named the global, us and eu regions.